A build-failure triage agent reads a log, runs a test and opens a config file before it reports back. Its author fears that each result handed back to the model wipes out the reasoning so far, and has begun pasting notes into every step.

With Claude Haiku 4.5 on the Claude API, the notes aren't needed for that purpose. The model strips earlier thinking blocks, which hold Claude's reasoning, only when it receives a user message that isn't a tool result. A user message carrying a `tool_result` continues the turn in progress, so the blocks that the agent sends back stay in the context window and are billed as input.

Stripping happens when an engineer types something new, such as "Now check the nightly build." That plain-text message removes all earlier thinking blocks, and the prompt cache misses from the first of them. Thinking block clearing can change this default.